**Q: How do I know when an Agent SDK run is finished, what it cost, and whether it worked?**

All of that comes in the `ResultMessage`, which marks the end of the agent loop in the Claude Agent SDK. It contains the final text result, token usage, cost and session ID.

For the outcome, read two fields together: `subtype` and `is_error`. Between them they tell you whether the task succeeded, failed or hit a limit. For instance, a run that uses up its `max_turns` / `maxTurns` cap before the final response ends with subtype `error_max_turns`.

Detect the message with `isinstance(message, ResultMessage)` in Python or `message.type === "result"` in TypeScript. Keep iterating after you see it, because a few trailing system events can still follow.